Telling apart Automation, Augmentation and Agency, three emerging forms of human collaboration with AI, is one of two abilities that a Claude Academy learner should gain from a single lesson. The other is grasping the meaning of AI Fluency and its importance while technology changes quickly. Both goals belong to the lesson called "Why do we need AI Fluency?".